**Q: Zoom iOS Meeting SDK: is the passcode variable mandatory?**

Not always. `ZOOM_MEETING_PASSWORD` holds the meeting passcode, and the iOS Meeting SDK reference in the partner-built Zoom plugin (anthropics/knowledge-work-plugins, Anthropic's GitHub repository) marks its requirement as "Conditional". That sets it apart from `ZOOM_SDK_KEY`, `ZOOM_SDK_SECRET` and `ZOOM_ROLE`, which the same reference marks as required outright.

When you do need the passcode, the reference points to two places: the Zoom invite details or the Meetings API. The invite and the Meetings API are also among the places it lists for `ZOOM_MEETING_NUMBER`, the meeting identifier.